After every weekly committee call, Rosa, who volunteers as secretary for a community garden association, emails the recap to attendees by hand. Her nephew offers to automate it.

He follows the post-meeting summary pipeline from the AI Companion Integration guide in the partner-built Zoom plugin (anthropics/knowledge-work-plugins). It listens for the `meeting.ended` webhook and then waits, since Zoom's summaries are not instant. Next it fetches the summary by the meeting's UUID, saves it to a database and sends it to participants:

```javascript
webhooks.on('meeting.ended', async (meeting) => {
  await delay(60000); // Processing time varies
  
  const summary = await getMeetingSummary(meeting.uuid);
  
  await saveSummaryToDatabase(summary);
  await sendSummaryToParticipants(meeting.participants, summary);
});
```

The 60000 ms delay is the example's figure; the guide notes that processing time varies and that a webhook can replace the wait. `getMeetingSummary` calls `GET /v2/meetings/{meetingUUID}/meeting_summary`.